# How to Monitor a Self-Hosted Claude Agent SDK Agent

Two kinds of signal are worth wiring up: OpenTelemetry exports, which show what an agent did, and `mirror_error` messages, which show failed transcript writes.

**Step 1: Turn on OpenTelemetry export.** Set the variables at the container or orchestrator level. Your `query()` calls then send spans, metrics, and log events to your collector, revealing which tools ran, how long each took, and where a session stalled. This configuration exports all three signals over OTLP, the OpenTelemetry protocol:

```bash
CLAUDE_CODE_ENABLE_TELEMETRY=1
CLAUDE_CODE_ENHANCED_TELEMETRY_BETA=1
OTEL_TRACES_EXPORTER=otlp
OTEL_METRICS_EXPORTER=otlp
OTEL_LOGS_EXPORTER=otlp
OTEL_EXPORTER_OTLP_PROTOCOL=http/protobuf
OTEL_EXPORTER_OTLP_ENDPOINT=http://collector.example.com:4318
```

Replace the endpoint with your collector's address. Only traces need `CLAUDE_CODE_ENHANCED_TELEMETRY_BETA`, so leave it out when you export just metrics and logs.

**Step 2: Know what the export omits.** Prompt text and tool inputs are excluded by default. Including them takes separate opt-in flags.

**Step 3: Watch the message stream for mirror failures.** A `SessionStore` adapter mirrors transcripts to durable storage on a best-effort basis. If a batch cannot be delivered, the SDK discards it, emits a system message with subtype `mirror_error`, and lets the query carry on. When the store's durability matters, raise an alert, as in this TypeScript SDK example:

```typescript
import { query, type SessionStore } from "@anthropic-ai/claude-agent-sdk";

declare const userInput: string;
declare const sessionId: string;
declare const sessionStore: SessionStore;
declare function sendAlert(text: string): void; // your own alerting code

for await (const message of query({
  prompt: userInput,
  options: { resume: sessionId, sessionStore },
})) {
  if (message.type === "system" && message.subtype === "mirror_error") {
    sendAlert(`Transcript batch dropped for ${sessionId}`);
  }
}
```

The code uses top-level `await`, so save it as a `.mts` file or set `"type": "module"` in `package.json`.